Some of Dalia's requests to a coding assistant are trivial, such as renaming a variable, and some are hard, such as untangling a failing build. As the person watching her startup's engineering budget, she wonders whether she must choose a model by hand every time to avoid overpaying for small jobs.

Grok Build, an AI coding platform listed on Claude Marketplace, addresses this under the heading "The right tool for the job". According to the listing, each request is routed to the best model for the task at hand, and the routing balances two things: intelligence and cost. The choice is made per request, so by that description Dalia's variable rename and her build problem would each be routed according to what that particular task calls for.